**The rules.json format in tres-erp-rule-suggestions**

`rules.json` is the JSON array in which the TRES Finance plugin's tres-erp-rule-suggestions skill stores approved ERP rules. Each rule has `name`, `conditions`, `accounts` and `is_ignore`. Only condition keys with values are included, such as `tags` or `asset_class` entries with `name` and `verification_status`. `"is_default": true` marks the default rule, which the upsertRule mutation creates as `type: "DEFAULT"`. `is_ignore: true` marks an ignore rule, whose matching transactions are excluded from the journal.

```json
{
  "name": "ENA Inventory",
  "conditions": {
    "asset_class": [{"name": "Ethena", "verification_status": "verified"}]
  },
  "accounts": {
    "inventory_account": "019cb750-28f8-72b7-8af0-8c9fba1d7555"
  },
  "is_ignore": false
}
```